`claims` and `condition` cover different kinds of JWT claims in a Workload Identity Federation rule on Claude Platform. `claims` is a map from top-level claim name to the required exact string value. `condition` is a Common Expression Language (CEL) expression, used for nested, numeric, boolean, list or map claims. A CEL condition is a security boundary: one that evaluates to `true` for more inputs than intended grants broader access than intended. Prefer the static matchers when they express the constraint.